`_template/PREFLIGHT.md`, the checklist that contributors to anthropics/claude-code-playground complete before a pull request, bans several kinds of internal reference from an entry. These are internal codenames, go-links, internal hostnames or URLs, Slack links, and links to employee-only documents. The ban applies anywhere in the entry, and the checklist names code, comments, prompts, screenshots and transcripts as places it covers.